**Q: Hi! Pretty new to this. When Claude Code does computer use on my Mac, do I have to sit on my hands until it finishes?**

On macOS 15 or later, no. Claude Code 2.1.340 changed computer use on those versions of macOS to work in the background, so you can keep using your Mac while Claude works in apps. If you preferred the earlier behavior, you can go back to it. Open `/config` and change the setting called "How Claude uses the apps you allow". The background behavior was announced for macOS 15 or later, so check your macOS version first.